# Decision guide: should a Claude Tag Google credential cover Cloud Storage?

In Claude Tag, covering `storage.googleapis.com` with a Google credential changes two kinds of download (current behavior, may change):

* **Signed URLs.** Agent Proxy, which attaches credentials to Claude's requests, adds the connection's token. Google evaluates the identity's access and not the signature in the URL.
* **Go modules.** Large modules can fail to download, since Go's default module proxy sends the client to a signed URL on that host.

**Case 1: a federated Google Cloud connection that Claude doesn't need for Cloud Storage.** In **Allowed hosts**, list only the other Google hosts Claude needs, and allow `storage.googleapis.com` without a credential. Claude can then download Go modules and signed URLs from that host.

**Case 2: a federated Google Cloud connection that Claude does need for Cloud Storage.** Keep the host covered and handle each limit separately:

* Grant the identity access to each object that Claude fetches through a signed URL.
* Point `GOPROXY` at your own module mirror in the channel's environment variables, and allow the mirror's host. Choose a mirror that doesn't redirect to Cloud Storage.

**Case 3: a connector with a Google service account key.** The signed URL and Go module limits apply here as well if the connector's **Allowed websites** cover Cloud Storage, which `*.googleapis.com` does. When Claude doesn't need the connector for Cloud Storage, list the Google API hosts it does need instead of the wildcard.